**Q: Model responses get cut off in the OpenTelemetry data that Claude Code sends us. Where does that limit come from, and can I change it?**

The limit is `CLAUDE_CODE_OTEL_CONTENT_MAX_LENGTH`, an environment variable available in Claude Code v2.1.214 or later. It caps the length of content-bearing OpenTelemetry attributes: model responses, tool content, system prompts, and raw API bodies. Length is counted in UTF-16 code units and includes the truncation marker. The default is 61440, or 60 KB.

Raise it only if your telemetry backend accepts attribute values larger than 64 KB. Lowering it cuts telemetry volume:

```bash
export CLAUDE_CODE_OTEL_CONTENT_MAX_LENGTH="30720"
claude
```

If you change it in a settings file instead, relaunch Claude Code, because OpenTelemetry monitoring keeps its startup values.